Quoting a job at a 3D-printing shop takes two checks: the filament price, which returns at once, and a print-time simulation, which runs much longer. Claude asks for both in the same response. The shop's developer knows that all results belong in one message and wonders what to put there for the simulation that hasn't finished.

Async tools on the Claude API cover this case. The usual rule still holds: when Claude makes multiple tool calls in one response, the application sends all the results back in a single `user` message. With async tools, the slow call's result in that message is a running result, which stands in for work still in progress. Its outcome follows in a later message.

For the print shop, the first `user` message holds the filament price alongside a running result for the simulation. The finished time estimate is delivered afterward in a later message.